`custom_id` and `params` are the two fields of every object in the `requests` array that creates a Message Batch, a group of Messages API requests that the Claude API processes as a batch. The first is an identifier for that entry. The second holds exactly the parameters of a standard Messages API request. In the Anthropic TypeScript SDK, a one-entry batch looks like this:

```typescript
const batch = await client.messages.batches.create({
  requests: [
    {
      custom_id: "my-first-request",
      params: {
        model: "claude-opus-5-6",
        max_tokens: 1024,
        messages: [{ role: "user", content: "Hello, world" }]
      }
    }
  ]
});
```